The `developer` organization role gives read access to organization webhook endpoints, a Claude API beta: such an account can list endpoints and get one. It can't create, update, or delete an endpoint, or replace a signing secret, because those requests need `admin`, which can also list and get. These role rules cover personal keys, service account keys, and `org:admin` tokens, apart from a token scoped to a non-default workspace, which can make none of the requests.